A backend engineer is curious where the guidance comes from as his Claude Code plugin takes shape, and why nothing about slash command files has been loaded. The `/plugin-dev:create-plugin` workflow in Anthropic's plugin-dev plugin assigns the toolkit's skills to particular phases.

Phase 2, Component Planning, loads plugin-structure to understand the component types. Phase 5, Component Implementation, loads skill-development, agent-development, hook-development, mcp-integration and plugin-settings as needed, so a plugin without hooks has no call for hook-development. In Phase 6, Validation & Quality Check, the agents use skills automatically.

The missing skill is command-development. The workflow loads it in Phase 5 only for the legacy `commands/` layout, because new plugins should create user-invoked slash commands as skills in `skills/<name>/SKILL.md`. The engineer's plugin uses that newer layout.